**Q: I just heard Claude is on the Apple Watch. What would I actually do with it on a screen that tiny? Is it only for looking at stuff?**

It does more than display things. Anthropic names two uses for Claude for Apple Watch: you can start a new voice conversation, or you can approve actions. A voice conversation means speaking with Claude from your wrist. The example Anthropic gives is an everyday one, asking what to make for dinner while you walk. In that case you would open Claude on the watch, begin a new conversation, and ask the question out loud while you keep moving.